**One purpose per command, tested on every installation**

Each Claude Code plugin command should serve a single clear purpose, with complex logic moved into scripts and multi-step workflows handed to agents. Its author should also confirm that paths work everywhere, try the command with different arguments and validate its error cases. In the plugin-dev plugin's command-development reference, found in the anthropics/claude-plugins-official repository, these points close the Best Practices Summary as "Keep commands focused" and "Test across installations".